Being unable to claim your own name, your brand, or a fan or parody name as an @name on Claude is a reason to contact support. Anthropic reviews such requests but can't promise any particular result. The name may be taken, used before, reserved, close to an existing one, or against the rules, and picking another is the usual answer. Certain names trigger a quick verification so the right person receives them, handled through the steps shown or through support. All of this applies to Claude usernames, which are in beta on Ultra plans.